Binary noise fills the terminal when a developer at a 3D-printing marketplace requests stored records from the Access Transparency log and feeds the body to a JSON parser.

What he fetched is an entry bundle from the transparency log (beta):

`GET /v1/compliance/transparency_log/tile/entries/{index}`

It comes back as `application/octet-stream`, holding consecutive leaf entries, each prefixed with its length as a big-endian `uint16`, as tlog-tiles specifies. His parser should read the two-byte length, take that many bytes as one entry, and repeat.

The entries are event plaintext, the canonical bytes of each Access Transparency event. For that reason the whole transparency log surface of the Compliance API requires the Activity Feed's scope. Addressing, the partial `.p/{width}` form, caching, and errors are identical to those of hash tiles.